**Q: I wrote `mcp-proxy.yaml` for my Claude Platform MCP tunnel. Which path inside the container does it need to appear at? I guessed `/etc/mcp-proxy/`.**

The path is `/etc/mcp-gateway/config.yaml`, so both the directory and the file name differ from your guess. On the host, the file lives at `./config/mcp-proxy.yaml` inside the deployment directory, and the reference Docker Compose file mounts it read-only into the `mcp-proxy` service:

```yaml
mcp-proxy:
  volumes:
    - ./config/mcp-proxy.yaml:/etc/mcp-gateway/config.yaml:ro
    - ./data:/data:ro
```

The second mount gives the proxy read-only access to `./data`, the directory that the setup component writes to on the programmatic access path. MCP tunnels on Claude Platform are in research preview.